**aws-external-anthropic.{region}.api.aws**

This hostname pattern is where API requests go on Claude Platform on AWS:

```text
aws-external-anthropic.{region}.api.aws
```

The `{region}` placeholder stands for the AWS region of your workspace. The hostname resolves to AWS IP address ranges, which AWS publishes at https://docs.aws.amazon.com/vpc/latest/userguide/aws-ip-ranges.html. Anthropic's inbound IP addresses, the ones a network connects to when reaching the Claude API directly, don't apply to these requests.